A painting contractor uploads a photo of his crew's paper timesheets. Next to one painter's name, someone has written an hourly figure higher than the one in the payroll system, and he asks which number Claude will use.

Claude uses the figure in the payroll system. The payroll-prep skill in Anthropic's Small Business plugin takes pay rates from the payroll record and never from the timesheet, and the rule is the same whether that record is Gusto or QuickBooks Payroll. The skill gives its reason in one line: "A rate written on a paper timesheet is a note, not a record." The painter's pay is therefore figured at the rate held in the contractor's payroll system, whatever number is penciled beside his name.